**Four invariants for code that manages a Claude message thread**

When Python code passes the beta `thread` field to `client.beta.messages.create` itself (beta `message-threads-2026-08-12`), it owns `history`, its copy of the conversation, and `previous_id`, the id of the response to continue from. These invariants describe a correct turn function on the Messages API.

**1. A turn stops at its first reply.** The function considers a continue request, then a create request with the full conversation, then a request with no `thread`. The continue step applies only when threading is on and `previous_id` is set. Each later step is guarded by `reply is None`, so it fires only when the earlier ones produced nothing.

**2. Unrecognized errors escape.** On a continue request, the function absorbs `thread_not_found`, `thread_already_continued`, `thread_continue_in_flight` and `thread_unsupported_request`, and raises any other `anthropic.APIStatusError`. On a create request it absorbs only `thread_unsupported_request`.

**3. History changes last.** Recording happens after a reply has arrived and has been checked:

```python
history.extend(new_messages)
history.append({"role": "assistant", "content": reply.content})
previous_id = reply.id
```

An exception raised under invariant 2 exits before these lines, so a failed turn leaves `history` exactly as it was.

**4. A refused turn ends its thread.** This check sits directly above the recording code:

```python
if reply.stop_reason == "refusal":
    previous_id = None
    return reply
```

Neither the refused messages nor the refusal are stored. With no id to continue from, the next turn skips the continue step and sends the whole conversation, creating a fresh thread provided threading has not been turned off for this conversation.